With a board meeting an hour away, the director of a food bank wonders whether there is still time to have an AI assistant investigate regional donation trends and write them up.

Anthropic gave timings for Claude's advanced Research, the mode in which Claude investigates many sources and compiles a report, in its May 1, 2025 announcement. Reports are delivered in anywhere from five to 45 minutes. Most complete in five to 15 minutes, while Claude may take up to 45 minutes for more complex investigations. Anthropic described this as work that would typically take hours of manual research. By those figures, even a complex request started now would finish inside her hour, though a 45-minute run would leave her only about 15 minutes to read the result.